Whether a reconciling item clears by itself, needs a correcting journal entry or lacks an immediate explanation decides where it is filed in Anthropic's finance plugin. Items that clear without action are Timing Differences, or Category 1. Those calling for a journal entry are Adjustments Required, or Category 2. Anything that cannot be explained right away falls under Requires Investigation, or Category 3. This three-part scheme comes from the plugin's `reconciliation` skill in the GitHub repository anthropics/knowledge-work-plugins.